**Choosing between output for a person and output for a parser**

A model record saved to a file for another program should be JSON, and in the `ant` CLI for the Claude API either `auto` or `json` produces it in indented form. A boxed layout intended for human eyes comes from `pretty`, which must stay away from JSON parsers because its output isn't JSON. The remaining four choices are `jsonl`, `yaml`, `raw` and `explore`, making seven values in total for the `--format` flag.

```bash
ant models retrieve --model-id claude-opus-5-6 --format json > model.json
```